`find_standard_statement` is the Learning Commons Knowledge Graph tool that the `k12-lesson-differentiation` skill (GitHub repository anthropics/k12-teacher-skills) uses to resolve an academic standard, whatever the subject. The skill passes two parameters when they are known: `academicSubject`, and `jurisdiction`, which is the U.S. state. After a standard is chosen, Claude is told to extract three items from it: the verbatim statement text, its `code`, and its `caseIdentifierUUID`. That last identifier is stored because all subsequent Knowledge Graph calls require it.